An attorney is reviewing an AI vendor agreement for a client and hesitates over one provision. He could fix it by changing a few words, or he could swap in a cleaner sentence of his own. Both would work, and he can't decide.

The `/vendor-ai-review` skill, part of the `ai-governance-legal` plugin in Anthropic's `anthropics/claude-for-legal` repository, gives Claude a tiebreaker for sizing redlines (proposed contract edits): "When in doubt, smaller."

Its reasoning concerns how the client reads the work. A client who receives a surgical redline, one that changes only the words that need changing, trusts that the reviewer read carefully. A client who receives a wholesale replacement wonders whether the reviewer read at all. Applied to the attorney's dilemma, the rule picks the few changed words over the new sentence, provided they achieve the team's playbook position.